# Handoff memo: you now own our claude.ai IP allowlist

Now that you are an owner of our Claude Enterprise organization, you can edit its IP allowlist, the beta setting that blocks access from unlisted IP ranges. Owners and primary owners are the only people who can. Admins can't, so their requests will come to you.

**Where it lives.** Go to claude.ai/admin-settings/organization#ip-allowlist, which is **Organization and access** under **Organization settings**. The **IP allowlist** toggle turns the feature on. To add a network, click **Add IP range**, type one or more comma-separated addresses or ranges, and press Enter. Your edits stay inactive until you click **Save** and confirm.

**The checkbox we keep selected.** **Allow owners to access this settings page from any IP address** is on, as Anthropic recommends. The Claude Console's equivalent is **Allow admins to access this settings page from any IP address**. It lets an owner repair the list from any location. We accepted the cost: an attacker who takes over an owner's session could alter the list remotely too.

**How we audit edits.** We set up the Compliance API, so its Activity Feed records allowlist changes. Look there for edits that no owner recognizes. Organizations without the Compliance API set up don't have this record in the feed.

**If you get blocked yourself.** Owners are subject to the list like everyone else. Because the checkbox is selected, you can open Claude in a browser and click **Open IP allowlist**, or visit the settings page directly. Click **Add it** to list the address you're on, or switch the allowlist off, then click **Save** and confirm. Expect up to 15 minutes before access returns.